Marcus, a developer at a design agency, has had Claude Code build a web page of rough interface ideas. He wonders who can see it right now, and whether he could later post the link for a client at another company.

The page is an artifact, the kind of live, shareable page that Anthropic announced for Claude Code on June 18, 2026. Every artifact is private to its author by default, so at this point his teammates do not have the page. When he is ready, he can share it with teammates and his organization directly from the page. Sharing stops at the organization's edge: artifacts are viewable only by authenticated members of the organization and cannot be made public. A client who is outside the agency's organization therefore cannot view Marcus's page.